**Claude Tag configurations on self-hosted environments**

Teams that wanted Claude Tag configurations on their self-hosted environments got support for them in Claude Code 2.1.353, dated December 18, 2026. The feature belonged to the self-hosted runner and shipped as a public beta for Linux. The support was provided through one command, `claude self-hosted-agent-proxy`, shown here:

```bash
claude self-hosted-agent-proxy
```